The beta header `skills-2025-10-02` now acts as a selector for response shape in the Claude Skills API, the API for creating and managing Agent Skills. It is not needed for access, because the Skills API is out of beta. A request that includes the header continues to work and receives the beta shapes. A request without it receives the current shapes. Migrating is optional, so an existing integration runs as before until you change it.